**New to Claude Managed Agents here. My agent has a custom tool that my own app executes. Is there any way to gate the calls before I run them?**

There is. Since December 9, 2026, custom tools in Claude Managed Agents accept a permission policy, which controls how each call gets approved. Two values give you a gate:

- `auto` has the server check each call.
- `always_ask` lets you approve each call yourself.

Pick `always_ask` when you want to make every decision, and `auto` when you'd like the server to do the checking. In either case your application has a job to do: it should run only the custom tool calls that are allowed, so don't execute every call just because the agent made it.